**Would falling back to an older model like `claude-haiku-4-5-20251001` get me a non-beta tool runner?**

*My thinking was that beta labels follow the newest models and the established ones are past that stage.*

That reasoning doesn't apply here. The Claude SDK tool runner is in beta on every model, so `claude-haiku-4-5-20251001`, `claude-sonnet-4-6` and `claude-opus-5-6` all get the same status. In the Python SDK you reach the runner through the beta namespace whichever model ID you pass:

```python
runner = client.beta.messages.tool_runner(
    model="claude-haiku-4-5-20251001",
    max_tokens=1024,
    tools=[calculate_sum],
    messages=[{"role": "user", "content": "What is 15 + 27?"}],
)
```

Here `calculate_sum` stands for a tool defined with the `@beta_tool` decorator. Choose the model on other grounds, since swapping it leaves the tool runner's beta label in place.